**Q: Claude fixed a bug in my Claude Code cloud session, then ran the build in the connected folder on my Mac, and the fix wasn't there. I assumed the two were the same files?**

They are two separate sets of files. A cloud session has its own cloud copy of your repository, and the folder on your connected computer is distinct from it. When Claude works in that folder, it uses the files that are in the folder.

You can bring the changes over through GitHub if the folder is a clone of a GitHub repository that the session can push to. Ask Claude to push its cloud changes and pull them into the folder, then have it run the build again.